**Q: Odd one. We turned off our EFS mark for a customer, `programs.efs` went empty, and now it has a value again. Did the removal get reverted?**

Not necessarily. Check whether the customer applied for Enterprise Frontier Safeguards (EFS) on their own and Anthropic approved that application too. Your platform's eligibility mark and that approval are separate, and removing your mark doesn't end the approval.

In that situation, the `programs.efs` field on the Claude Platform user profile (`Programs.Efs` in C# and Go) can keep its value, or regain it later. What ends EFS through your platform in this case is moving the customer's traffic off EFS.